# What sensitivity label blocking guards in Claude for Excel, PowerPoint, Word, and Outlook

A Microsoft Purview sensitivity label is a marker on a document or email. On Enterprise plans, an organization can choose labels that the Claude add-ins for Excel, PowerPoint, Word, and Outlook do not work with. The setting applies to members who sign in with an account in that Claude organization. Organizations that manage the add-ins from the Enterprise Admin Console set document access policies on its Office Agents page instead, and connections through Amazon Bedrock, Google Cloud Vertex AI, Microsoft Foundry, an API key, or a gateway use `access_policies`.

The restriction falls on Claude rather than on the person. A user who can normally open a labeled workbook is still unable to have Claude reach it. Coverage is partial, however: some files and surfaces lie outside it, so the setting should not take the place of the organization's own access controls.

Some gaps concern how content arrives. Text that a user types or pastes is outside label blocking, so a paragraph copied out of a blocked Word document and pasted elsewhere is not protected by it. Embedded and linked content is outside it as well. That category includes files embedded in a document, links, and formulas or fields that point to other files.

Another gap concerns timing. The add-in has to load the organization's list of blocked labels. When it cannot, for example the first time it is opened on a device, Claude may read and work with content that carries a blocked label until the list has loaded.